Developers with API accounts who wanted Anthropic's SDKs to handle the tool loop for browser use and computer use got that option, as a beta, on October 7, 2026. On that date the Claude changelog reported the feature for the Python SDK and the TypeScript SDK, under the heading "The Python and TypeScript SDKs now run the tool loop for browser and computer use."